A documentary research assistant calls server tools, drafts most of a long historical briefing, and then gets refused. The app discards the draft and restarts on another model, so the filmmaker's studio pays for the whole answer and the tool runs again.

Continuing is cheaper when it is possible. With fallback credit, a beta on Claude Platform that requires `fallback-credit-2026-07-01` on the refused request, the retry can send the partial response back along with the credit token. The fallback model, which takes over the request, writes only the remaining part of the briefing. Server tools that had already finished aren't billed again. The draft itself is not free to resend: the partial response is billed as normal input. The tools' first run isn't refunded either, and the token expires after 5 minutes.